**Some requests in our app use a feature that threads reject. Can the Claude SDK helper just drop threading for us rather than fail?**

Yes, if you opt in. With the default setup, the helper for message threads (beta) passes a `thread_unsupported_request` error through to your code. Create the helper with `unsupported_request_behavior` set to `continue_unthreaded`, and after that error it carries on without the `thread` parameter. Those are the Python spellings; TypeScript, Java, and PHP name the option `unsupportedRequestBehavior`, and Go and C# name it `UnsupportedRequestBehavior`.

Keep a handler for `thread_fingerprint_mismatch`, which reaches your code too. A continue request returns it as a 400 error, for instance, when it adds or drops `fallbacks` partway through a thread.